# Worked example: choosing an advisor for Claude Haiku 4.5 on AWS

A team runs a coding agent on Claude Platform on AWS with Claude Haiku 4.5 as the executor, the fast model that does the work. They want the beta advisor tool, so that the executor can consult a higher-intelligence advisor model mid-generation. Which advisors are candidates?

**Start with the pairs.** A Claude Haiku 4.5 executor accepts `claude-mythos-5-2`, `claude-fable-5-2`, `claude-mythos-5-1`, `claude-fable-5-1`, `claude-mythos-5`, `claude-fable-5`, `claude-opus-5-6`, `claude-opus-5-5`, `claude-opus-5`, `claude-opus-4-8`, `claude-opus-4-7`, `claude-opus-4-6`, `claude-sonnet-5-6`, `claude-sonnet-5-5`, `claude-sonnet-5`, `claude-sonnet-4-6` and `claude-haiku-5-5`. The team's first idea, using Claude Haiku 4.5 in both roles, is ruled out because it is not among its own advisors. A different model, such as Claude Haiku 5.5 or Claude Sonnet 4.6, has to fill the role.

**Filter by platform.** Claude Platform on AWS offers the feature in beta, through both the Messages API and Claude Managed Agents, for Claude Fable 5.2, Fable 5.1, Fable 5, Opus 5.6, Opus 5.5, Opus 5, Opus 4.8, Opus 4.7, Opus 4.6, Sonnet 5.6, Sonnet 5.5, Sonnet 5, Sonnet 4.6, Haiku 5.5 and Haiku 4.5. No Claude Mythos model appears, unlike on the Claude API. Removing the three Mythos advisors leaves fourteen candidates.

**Pick the API.** The team wants the `max_uses` option. That points to the Messages API, where the request's `tools` includes an `advisor_20260301` tool carrying the advisor model, and where `max_uses`, `max_tokens` and caching options are available. The Managed Agents `advisor` setting offers none of them. The team settles on Claude Sonnet 4.6, which passes both the pairing check and the platform check.